The clinical-note-extract skill in Anthropic's anthropics/healthcare repository accepts notes as pasted text, file paths, a directory, PDFs, a FHIR connector or a database query. It tells Claude to resolve each one to plain text and call the saved workflow with one `{id, text}` per note. The `rules` argument is the verbatim content of `references/rules.md`.

```
Workflow({
  scriptPath: "<this skill dir>/workflows/extract-batch.js",
  args: {
    notes:  [{id, text}, ...],     // one or many
    schema: <the schema from step 1>,
    rules:  <Read references/rules.md verbatim>
  }
})
```